The search-strategies reference bundled with the cowork-plugin-customizer skill in Anthropic's knowledge-work-plugins repository gives one query for finding an organization's channel and team names during plugin customization:

```
"standup" OR "engineering" OR "releases"
```

It also says to look for channel naming patterns. Channel/team names form the third of its organization-value categories, after workspace/project IDs and team conventions.